**Generating Lucidchart diagrams from a Claude conversation**

Someone who wants a starting diagram in Lucidchart can get one out of a conversation with Claude. Claude generates the foundational diagram directly from that conversation, using an integration found in the Claude marketplace. That integration is the Lucid connector, whose marketplace entry carries the tagline "Ideate, diagram, and align teams."